Personal Finance in Claude works with accounts you have linked, and using those accounts affects how a chat is treated afterward. Once Claude has used your linked accounts in a conversation, it is designed not to save anything from that conversation to memory. It is also designed not to include that chat when it later searches your past chats for context.